In Enterprise Frontier Safeguards (EFS), currently in beta, the retention period is the limited number of days that Sealed Safety Data remains in the customer's bucket after the request is sent. Sealed Safety Data means prompts, responses, and model reasoning encrypted in Anthropic's format. On Claude Platform and on Claude Models on Google Cloud (Anthropic managed), the period is up to 28 days. Removal can trail it: Google Cloud Storage buckets permanently remove an object at least a day after deleting it, and on Claude Platform with Amazon S3, old versions and some objects stay longer.